While cleaning up her team's onboarding script, an administrator finds a line someone added when the company first ran Claude Code on Amazon Bedrock:

```bash
export CLAUDE_CODE_ENABLE_AUTO_MODE=1
```

She wonders whether deleting it will take auto mode away from her developers.

On current releases it won't. Claude Code accepts `CLAUDE_CODE_ENABLE_AUTO_MODE` only for compatibility with older releases, and the variable has no effect. Auto mode is available by default on every provider, including Amazon Bedrock, Google Cloud's Agent Platform, Microsoft Foundry, and signed-in Claude apps gateway sessions.

The line had a purpose once. In Claude Code v2.1.158 through v2.1.206, setting the variable to `1` was required to make auto mode available on those providers. Unless a machine still runs a version in that range, she can delete the line.